A tool call is the right carrier for any decision that application code must act on in the Claude API. Claude emits it as a `tool_use` block holding a tool name and a JSON object of arguments. When code instead uses a regex to extract the decision from Claude's output, that is a clear sign to adopt tool use. Parsing free-form text to recover structured intent shows that the structure belongs in the tool schema.